**Controlling remote use of a linked computer**

Once a member links a computer through the Claude desktop app, a Claude Enterprise admin may want to decide whether scheduled tasks, or tasks run from web and mobile, are allowed to use that machine. The admin may also want every new device verified by the member. In the unified Claude experience, the combined Chat and Cowork product, those needs are covered by the settings named Computer access and Trusted Devices.